**Q: New to this. When people talk about giving Claude a "skill," is that just a text file with instructions in it?**

That's close to the whole idea. Anthropic's data team, writing about Claude Tag in August 2026, defined a skill as a markdown file with natural language instructions and files that Claude can reference when needed. Its purpose is to teach Claude how to do a task in line with a team's style and requirements. In Anthropic's Slack analytics agent, for example, one skill teaches Claude which tables to use, while another sets out charting conventions. In that deployment the skill files are markdown on disk, and the agent reads them like any other project file.